**Did Anthropic accept the connect token?**

After starting a Docker Compose MCP tunnel stack in Claude Enterprise, the tunnel client's log tells you whether the connect token was accepted. One search covers both the success message and the message that should be missing:

```bash
docker compose logs tunnel-client | grep -E "relay authenticated|at capacity"
```

You want zero matches for `at capacity`. You also want your route names to show up, and they do so in the lines that confirm acceptance, which read `relay authenticated`.